A campsite-booking service has a unit test asserting that any Access Transparency event with a position number attached is permanently on record. The same codebase feeds that number into the hash it rebuilds for the event. Both choices misread the field.

The number is `transparency_log_leaf_index`, served on the Compliance API Activity Feed. It says where to look in the organization's transparency log (beta), an append-only, signed record of these events. It proves nothing about commitment. To establish that, fetch an inclusion proof and check it against the event bytes from the feed:

```bash
curl --fail-with-body -sS -G \
  "https://api.anthropic.com/v1/compliance/transparency_log/inclusion" \
  --data-urlencode "leaf_index=41" \
  -H "x-api-key: $ANTHROPIC_COMPLIANCE_ACCESS_KEY" \
  -H "anthropic-version: 2026-10-21"
```

The index should also come out of the hashing step. It is assigned at the moment the event is appended, and it is not among the fields that form the leaf, the event's entry in the log.